**`safeguards`, `safeguard_results` and related values**

Claude Code auto mode's server-side checks depend on these values crossing an LLM gateway unchanged:

- In the request: the `safeguards` field and the `dangerous-tool-use-2026-09-03` beta value.
- In a streaming response: `delta.safeguard_results` in the final `message_delta` event.
- In a non-streaming response: `safeguard_results` at the top level.
- In the response: the `tool_use` IDs.

If a comparison on both sides of the gateway shows any of them missing or holding a different value, pass it through.